**`claude plugin validate` and Claude Desktop name warnings**

`claude plugin validate` gained new warnings in Claude Code 2.1.221, released August 4, 2026. The command warns when a marketplace name or a plugin name would be rejected by Claude Desktop's managed marketplace sync, so both kinds of name are checked against it.

```
claude plugin validate
```